Priya returns from two weeks of leave to a half-finished project moving an old billing application to new code. She remembers that some analysis was done, but not which steps finished or what she should do now.

The Code Modernization plugin for Claude Code, published in Anthropic's claude-plugins-official repository, has a command for this moment: `modernize-status`. It takes one argument, `<system>`, the name of the system being modernized. It reports in one screen where that system's modernization stands: the progress so far, what has gone stale, and the exact next command to run. Its description begins "Where am I?" and ends "start here when unsure", so Priya runs it with her billing system's name before touching anything else.